**Before quoting a leverage multiple**

An MBA student is preparing a class slide comparing debt levels in a buyout. She has pulled numbers from three documents: one uses the lenders' earnings measure, one uses the company's adjusted earnings, and one uses cash flow. She wants to put a single multiple on the slide.

A warning in the synthetic analyst note from the knowledge wiki example data in Anthropic's claude-quickstarts repository applies here. That note is a demo document about Permira's offer for Squarespace, not real research. It says that neither credit-agreement Consolidated EBITDA nor company-reported adjusted EBITDA is comparable to unlevered free cash flow, which it calls the metric the company's advisors emphasize. Its advice: "Investors comparing leverage math across sources should check which definition is in play before quoting a multiple." She should identify which measure each document uses first, then state that measure next to any multiple.